A small manufacturer runs its connection between Claude and a parts database on one server with Docker Compose. The install was given the wrong identifier, an administrator has issued a replacement token, and the technician is about to paste it into a text editor.

For an MCP tunnel in Claude Enterprise, the new connect token belongs in `data/connect-token`. Run from the deployment directory, this command prompts for the token and writes the file with mode `0400`, owner `65532` and group `65532`:

```bash
(
  sudo -v && printf 'Connect token: ' && read -rs TOKEN; echo
  [ -n "$TOKEN" ] && printf %s "$TOKEN" |
    sudo install -m 0400 -o 65532 -g 65532 /dev/stdin data/connect-token &&
    sudo ls -l data/connect-token
)
```

The closing listing is the check: it should show the current time and a size above zero. The technician needs this step only because the old token isn't on the correct tunnel's page in claude.ai.